`tool_choice` and `disable_parallel_tool_use` are Claude API settings that invalidate the messages prompt cache when their values change. Toggling between images present and images absent does the same. Messages form the last level in the cache's `tools` → `system` → `messages` prefix hierarchy. When `tool_choice` has to vary in the middle of a conversation, consider putting cache breakpoints ahead of the point where it varies.